Zero data retention (ZDR) does not cover Claude Managed Agents, which is in beta. There is one exception: self-hosted Managed Agents is eligible under Legacy ZDR. A Managed Agents session is a stateful resource, and its transcript is kept until you delete it. An agent running in an Anthropic-managed `cloud` environment falls outside the exception.